An invoicing app gives Claude a tool for creating line items, and the developer has surrounded it with checks and retries in case the arguments don't match the declared shape. The Claude API offers strict tool use for this: the `strict` property on a tool definition makes tool names and inputs follow your tool definitions. The developer adds this property to the line item tool:

```json
"strict": true
```

`strict` is available on all tools with four exclusions: `mcp_toolset` (the MCP connector), `computer_toolset_20260801`, `browser_toolset_20260801`, and the wait tool (`wait_20261101`). The two toolsets reject `strict: true` with an `invalid_request_error`, and the wait tool produces a 400 error.

One combination is also ruled out. A user-defined tool with `strict: true` can't list a code execution caller in `allowed_callers`, so the line item tool can't be both strict and callable from sandboxed code.